**What's the worst that someone could do to Claude's network rules with a leaked `write:claude_tag` key?**

They could open Claude's network access in two ways. An Enterprise Admin API key carrying `write:claude_tag` can add allow entries for new hosts to a Claude Tag Bundle, and it can delete block entries. Authorship offers no protection: the key can remove a block regardless of who added it. The exception is read-only entries, which the API can't update or delete. Because of that reach, keep the number of people who hold such a key small. A job that only lists entries needs just `read:claude_tag`. The Claude Tag API is in beta and limited to Claude Enterprise organizations.